**Same code, two organizations, and only one gets "Unexpected value(s)"**
*I freelance for two clients. An identical Claude API request works with the first client's key, but the second gets "Unexpected value(s) ... for the `anthropic-beta` header." Is the API flaky?*

Probably not. That message has two possible causes: the beta name in the `anthropic-beta` header (which enables experimental features) is invalid, or the beta exists but the calling organization can't access it. Both arrive as a `400` error with the same wording, so the text alone won't tell you which applies. Compare the header values that each deployment actually sends, character by character, against the documented name. If they are identical and one organization succeeds, the name is valid, which leaves the second organization's access to that beta.